Claude's in-chat visuals are interactive. Since Claude generates its diagrams, charts, and interactive visuals with HTML and SVG, the user can interact with them directly in the conversation where they were built. This applies on Claude web and desktop, where the feature is in beta. It does not extend to photos or illustrations, which Claude does not generate the way image-generation tools do.